Anchor Activity and Flexible Grouping are two sections of the social studies teacher plan in Anthropic's `k12-lesson-differentiation` skill. Anchor Activity repeats the student-facing task printed on every worksheet, pulled from shared content with `from_shared: anchor_activity`, and adds one teacher-only line on when to deploy it and why it requires disciplinary reasoning. Flexible Grouping gives current tier assignments, the evidence or basis for placement (a prior sourcing task or exit ticket, or a default profile when no diagnostic data is available), and an explicit statement that groups are revisable after the formative check.